**Global instructions and folder instructions in Claude Cowork, compared**

Claude Cowork, which runs in the Claude desktop app, accepts two kinds of instructions that give Claude context beyond a single request. Global instructions are standing instructions for all sessions. Folder instructions are tied to a local folder.

| | Global instructions | Folder instructions |
|---|---|---|
| When they apply | In every Claude Cowork session | Whenever you select a local folder |
| What they hold | Preferred tone, output format, or background on your role and team | Project-specific context |
| Where they are found | Settings > Claude Cowork in the Claude desktop app | The Customize panel in Claude desktop |

Setting global instructions takes three steps. Go to Settings > Claude Cowork, click "Edit" next to Global instructions, then type your instructions and save.

Folder instructions can change without your editing them. Claude can update them on its own during a session as it learns more about how you work.

Access to the files themselves depends on connecting a folder. Claude Cowork sees no files until you explicitly connect one. It prompts you the first time you ask it to work with files, and you can connect more folders later.

As an example of the division, a preference about output format that should hold in all sessions belongs in global instructions, while background on one project belongs in folder instructions.